**We're not an AWS shop. I assumed external keys for the Claude API were AWS KMS only. Is that right?**

No, three key management providers are supported. When you create an external key config with `POST /v1/organizations/external_keys`, the required `provider_config` object carries the KMS provider's identity and auth coordinates, and its `type` field picks the provider:

- `"aws"` for AWS KMS
- `"gcp"` for Google Cloud KMS
- `"azure"` for Azure Key Vault

Each type has its own required fields. AWS needs `kms_arn`, Google Cloud needs `key_name`, and Azure needs `key_name`, `tenant_id` and `vault_uri`. A key held in Google Cloud or Azure is therefore registered through the same endpoint as an AWS key, with a differently shaped `provider_config`.